**I was about to paste sample tool calls into my system prompt so Claude can copy the format. Is there a built-in spot for that?**

Yes. Add `input_examples` to the tool's definition in the Messages API `tools` parameter. The Claude API includes those sample input objects in the prompt alongside the tool's schema, where Claude reads them as concrete patterns for well-formed tool calls.

The patterns carry three kinds of guidance: when an optional parameter should be included, what formats values should use, and how a complex input is structured. For a `get_weather` tool with a required `location` and an optional `unit`, this list shows a location format and shows calls with and without `unit`:

```json
"input_examples": [
  {"location": "Tokyo, Japan", "unit": "celsius"},
  {"location": "New York, NY"}
]
```

Each example must be valid for the tool's `input_schema`, and each adds input tokens.